The incident.io connector for Claude lists four follow-up tools and three catalog tools. The follow-up set is `follow_up_create`, `follow_up_list`, `follow_up_stats` and `follow_up_update`. The catalog set is `catalog_entry_list`, `catalog_entry_show` and `catalog_type_list`. Its Claude marketplace listing separately says that users can track follow-ups and browse their incident.io catalog.